Daniel has a working draft of a Zoom Team Chat app and wants feedback from two coworkers and from a friend who works at another company.

For the coworkers, the Zoom plugin's team-chat setup guide (anthropics/knowledge-work-plugins) describes a shareable link. On the **Local Test** page he goes to the **Authorization URL** section, clicks **Generate**, clicks **Copy**, and sends the URL to them.

The friend is a different case. The guide notes a security restriction: beta apps can only be installed by members of the developer's Zoom account. The link is meant for other users on Daniel's account, so his coworkers on that account can install the app, and someone outside it cannot while the app is in beta.